**Troubleshooting: a Claude API request did not run on Priority Tier**

*Symptom:* You expected prioritized handling, but `usage.service_tier` in a Messages API response is not `"priority"`. Priority Tier is the legacy service tier that serves requests ahead of all others for organizations with committed capacity.

*Does the organization hold a commitment?* The Messages API needs one before it can use Priority Tier, and new ones are not for sale. An existing commitment is usable through its contract end date.

*Does the request name the committed model?* Each commitment is made for one specific model version. If yours covers Claude Opus 4.7 and the code was changed to call `claude-opus-4-8`, the request is no longer for the version that the commitment names.

*Does the code opt out?* Search for `service_tier` set to `"standard_only"`. That value restricts a request to standard capacity. Remove it or use `"auto"`, because Priority Tier is already the default for an organization with a commitment.

*Was the capacity used up?* Requests beyond the committed capacity fall back to the standard tier on their own. With `service_tier="auto"` and a model that has a commitment, the response carries headers such as these:

```text
anthropic-priority-input-tokens-remaining: 9618
anthropic-priority-output-tokens-remaining: 6000
```

Their presence tells you that the request was eligible for Priority Tier, even if it was over the limit. A request needs sufficient capacity in both input and output tokens per minute to be assigned the tier, so check both values.